**Reference card: the read and write endpoints for workspace rate limits**

The Claude Rate Limits API has one endpoint for listing a workspace's limits and one for changing them. Both belong to the Admin API, and keys scoped to a single workspace don't work with them. An override is a value stored for the workspace in place of the organization's value.

**Listing**

- Path: `/v1/organizations/workspaces/{workspace_id}/rate_limits`
- Optional query parameter: `include_inherited`, which is `false` unless you set it.
- With `true`, one request returns overrides and inherited values together.
- A non-boolean value is rejected with a 400 error.

**Setting and clearing**

- Method and path: `POST /v1/organizations/workspaces/{workspace_id}/rate_limits/{rate_limit_id}`
- Scope: the single rate limit group identified by `rate_limit_id`.
- Availability: setting workspace limits is not available on Claude Platform on AWS.
- Body: a `limits` array of one or more `{type, value}` entries, with a different limiter type in each.
- Values: an integer, zero or greater, stores an override, and `null` clears one.
- Unnamed limiter types stay as they are.

**What the write returns**

The response is one `workspace_rate_limit` entry, in the same shape as an item in the list endpoint's `data`. Its `limits` shows the workspace's overrides on that group once the change is made. Suppose a model group begins with overrides of 1,000 requests per minute and 500,000 input tokens per minute:

| Request entries | Overrides in the response's `limits` |
|---|---|
| `requests_per_minute` set to `2000` | 2,000 requests and 500,000 input tokens |
| `input_tokens_per_minute` set to `null` | 1,000 requests only |
| Both types set to `null` | None; the array is empty |

Each row starts from the original two overrides.